After acquiring a smaller studio, a game publisher adds the studio's employees to its Claude organization. They keep their old email domain. The publisher's admin tool, which reads the Compliance API Activity Feed, shows no sign-outs or email-link sign-ins for them.

Since November 13, 2026, the Activity Feed records activities that belong to a member's account only when the member's email address is on a domain that the parent organization has verified. Sign-outs, account deletions, and sign-ins by email link or social login are among those activities.

To have the feed record them for members on another domain, the organization must verify that domain. Here that means verifying the studio's email domain. Verifying a domain can affect SSO, so the developer should review that effect with whoever manages single sign-on before going ahead.